**DEFLATE and STORE: compression rules for plugin archives**

DEFLATE and STORE are the compression methods that the Plugins API (Claude Enterprise only) accepts in an archive uploaded to create a plugin or a plugin version. The archive also cannot be encrypted, and it cannot hold symbolic links. A separate rule covers what is inside the upload: no file may have a name ending in `.zip`. Packaged MCP servers are allowed, using the `.mcpb` or `.dxt` extension.